# A Session from Join to Leave in the Zoom Video SDK for Linux

This sequence traces one session as the video-sdk/linux skill in the partner-built Zoom plugin (anthropics/knowledge-work-plugins) codes it. `video_sdk_obj` is the initialized SDK object, and events arrive in a subclass of `IZoomVideoSDKDelegate`.

**Before joining.** The application prepares a `ZoomVideoSDKSessionContext` that names the session (`sessionName`), holds its password (`sessionPassword`), sets the bot's name (`userName`) and carries a JWT in `token`. The same context holds `sessionIdleTimeoutMins`, the idle timeout in minutes. The skill's example sets it to 40; a value of 0 disables timing out.

**The join call.** `video_sdk_obj->joinSession(session_context)` returns an `IZoomVideoSDKSession*`.

**Others arrive.** The delegate's `onUserJoin(IZoomVideoSDKUserHelper*, IVideoSDKVector<IZoomVideoSDKUser*>* userList)` is handed the new users. The skill iterates with `GetCount()` and `GetItem(i)` and makes one subscription per person, where `videoDelegate` is the object receiving the video data:

```cpp
user->GetVideoPipe()->subscribe(ZoomVideoSDKResolution_720P, videoDelegate);
```

**A share status changes.** In SDK 2.4.12, according to the skill, `onUserShareStatusChanged` receives an `IZoomVideoSDKShareAction*` where it previously took `ZoomVideoSDKShareStatus, ZoomVideoSDKShareType`:

```cpp
virtual void onUserShareStatusChanged(IZoomVideoSDKShareHelper*, IZoomVideoSDKUser*, IZoomVideoSDKShareAction*) override {}
```

**Leaving.** SDK 2.4.12 has two forms of the leave callback: the plain `onSessionLeave()` and `onSessionLeave(ZoomVideoSDKSessionLeaveReason reason)`. The skill presents both this and the share signature as 2.4.12 examples that must always be verified against the headers of the SDK version in use.